**Questions and answers: two ways thinking blocks get dropped around Claude Fable 5.2**

*What are the two cases?* In the first, a conversation moves to a model that can't read the thinking blocks in its history. In the second, a request to Claude Fable 5.2 or Claude Mythos 5.2 fails the Claude API's prefix check, meaning that something before a thinking block changed, and you have asked for a drop in place of an error.

*Does the model-switch drop need any setting?* It happens by default. Send the entire conversation on each request as you switch away and back. The API takes out the unreadable blocks, charges nothing for them, and lets the request succeed.

*Does the prefix mismatch drop need one?* It does, because the default result on these two models is a 400 error. Opting in takes both the `thinking-binding-controls-2026-08-01` beta header and this field:

```json
{"thinking": {"block_binding": {"prefix_mismatch_behavior": "drop_block"}}}
```

*How do I see what was removed?* Read `input_transformations` in the response, which lists each dropped block. With `"drop_block"`, it is a top-level array. For model switches, sending the same beta header is what makes the response include the list. Java and PHP expose the field as `inputTransformations`, while C# and Go use `InputTransformations`.

*Can `"drop_block"` stay on permanently?* Treat it as a temporary measure while you fix the edit that fails the check. Output tokens can rise on Claude Fable 5.2 and Claude Mythos 5.2 when blocks are dropped.

*Should my client strip thinking blocks before a model switch to avoid paying for them?* There is no billing reason to do so, since blocks that the API drops as unreadable aren't billed.